Searching millions of organizations, finding funding opportunities, and reaching expert knowledge and news about the social sector are the capabilities that one Claude marketplace listing promises users through natural conversation with Claude. The listing belongs to Candid, a plugin that, by its own description, puts Candid's comprehensive data on nonprofits and funders directly inside Claude.